Players of a live coding-competition site ask an in-browser helper for hints while a clock counts down. The helper runs on Claude Opus 5.5 through the Claude API, and the developer wants more speed without switching to another model.

Fast mode is the Claude Platform feature to evaluate. It became available for Claude Opus 5.5 (`claude-opus-5-5`) on September 22, 2026, the same day the model launched.

Two conditions came with that release. Fast mode was a research preview, and its availability for Claude Opus 5.5 was announced for the Claude API. The model itself also launched on Claude in Amazon Bedrock, Claude Platform on AWS, Claude Models on Google Cloud (Google managed), and Claude in Microsoft Foundry, but the fast mode announcement named only the Claude API. The competition site already calls the Claude API, so it meets the platform condition.